**Q: How do I try a different effort level in Claude Code for one session only? And does passing `--effort` still permanently unlock a new model from its default effort?**

Press `s` in `/effort`. Claude Code 2.1.257 (September 1, 2026) added that key to change effort for the current session only, matching how `/model` works.

On the second point, the behavior you remember was replaced in the same release. The default-effort hold on a new model used to be lifted permanently by `--effort`; the release limited that to the session in which you pass the flag. It also made an effort level picked on claude.ai for a Remote Control session take effect while the hold is in place.